Approving a paused tool call in Claude Managed Agents takes one `user.tool_confirmation` for each id listed in `stop_reason.event_ids`, with `result:"allow"|"deny"` and optionally a `deny_message`. The pause shows up as `session.status_idle` with `requires_action`, after an `agent.tool_use` or `agent.mcp_tool_use` event. It also occurs when the server-evaluated `auto` policy cannot determine a call. Which tools pause depends on configuration: `bash` alone can be put on `always_ask` while the rest stay allowed. The per-tool override lives in `configs[].permission_policy`, and the toolset-wide setting is `default_config.permission_policy`.